**Calling signed AWS APIs from Claude Tag**

AWS service APIs such as Lambda, DynamoDB, and S3 require requests signed with Signature Version 4. To let Claude Tag call such an API on an `amazonaws.com` endpoint, for example `s3.us-east-1.amazonaws.com`, an admin adds a custom connector and sets its **Credential type** to **AWS SigV4**. A non-AWS API that happens to use the same signing scheme can't be reached this way, and neither can an API Gateway custom domain.